**Worked example: reading one member's preferences through the Claude Compliance API**

An administrator of an Enterprise organization wants to see the instructions that Jane Doe has saved. The beta `user_preferences` endpoint can be narrowed to her with the `user_ids[]` query parameter.

Her ID comes first. `GET /v1/compliance/organizations/{org_uuid}/users` enumerates user IDs, and hers is `user_01WxYzAbCdEfGhJkMnPqRsTu`. The request follows, with the organization's UUID in `ORG_UUID`:

```bash
curl -G https://api.anthropic.com/v1/compliance/organizations/$ORG_UUID/user_preferences \
    --data-urlencode "user_ids[]=user_01WxYzAbCdEfGhJkMnPqRsTu" \
    -H 'anthropic-version: 2026-10-21' \
    -H "Authorization: Bearer $ANTHROPIC_COMPLIANCE_API_KEY"
```

The version travels in the `anthropic-version` header and the key in the bearer `Authorization` header; the endpoint also defines an optional `x-api-key` header. Nine more IDs could be added, since the filter holds at most 10 per request. Had Jane left the organization, her ID would match nothing, because only current members are matched.

A 200 response looks like this:

```json
{
  "data": [
    {
      "conversation_preferences": "Always answer in British English.",
      "cowork_global_instructions": "Prefer short status updates.",
      "user": {
        "id": "user_01WxYzAbCdEfGhJkMnPqRsTu",
        "email_address": "jane.doe@example.com"
      }
    }
  ],
  "has_more": false,
  "next_page": null
}
```

The `data` array has one item per listed member. Its first field is Jane's "Instructions for Claude" text, its second is her Cowork "Global instructions" text, and `user` identifies her by `id` and current `email_address`. Outside the array, the boolean `has_more` tells whether another page can be requested, and `next_page` carries the token for that request or `null` on the last page, as it does here.